**Describing a URL placeholder to users**

When the URL of a remote Model Context Protocol (MCP) server contains a placeholder like `{tenant_id}`, the publisher can explain what the value means and mark it as required. In a `server.json` for the preview MCP Registry, that information is keyed by the placeholder's name and placed next to `type` and `url` in the `remotes` entry, under `variables`.

```json
{"type": "streamable-http", "url": "https://{tenant_id}.analytics.example.com/mcp", "variables": {"tenant_id": {"description": "Your tenant identifier (e.g., 'us-cell1', 'emea-cell1')", "isRequired": true}}}
```